Cyera's analytics team spends less effort running analyses itself and more on supplying employees with data and the context needed to understand it, which Steve Klementowski said has helped the team scale. The shift came about because employees across the company are doing their own data analytics with Claude. As Cyera's VP of AI put it, "Everyone in the company is doing self-service analytics now."